**Sending the same Code Artifact delete twice**

A script that deletes a Code Artifact such as `cart_abc123` and later sends the same request again gets 404 the second time, since the Artifact is already deleted. That is the behavior of Delete Code Artifact in the Claude Compliance API, reached at `DELETE /v1/compliance/apps/code/artifacts/{artifact_id}`. The 404 turns into a 403 `deletion_not_allowed` in cases where the server is unable to delete across all organizations the key reaches.